**"Audit the eval" means reviewing the test prompts, right?** A contractor built ours for a Claude-powered tutoring app.

The prompts are one of three parts. The audit that comes before hill-climbing (iterating on an app against a fixed eval) in the `/claude-api hillclimb` flow covers the cases, the runner that executes them, and the grader that scores the outputs. Reviewing prompts alone leaves the runner and grader unexamined. Where the eval came from matters here: one built outside the `/claude-api build-eval` flow has not been through these checks. Unless your contractor used that flow, run the audit on all three parts before you begin iterating.